**Design note: a competitive-analysis agent on the Python Claude Agent SDK**

*Why an agent.* A question about competitors does not contain its own answer. The information sits in external systems such as search engines, databases and APIs, and the order of lookups cannot be set beforehand, because each discovery determines what to look for next. These two traits make research an ideal agentic use case. They hold equally for investment research, literature reviews and technical troubleshooting.

*Standards go in the system prompt.* Research domains differ in what they demand. Financial analysis calls for different rigor than a summary of tech news. The system prompt, passed as `system_prompt` in `ClaudeAgentOptions`, is the place to encode research standards, preferred sources, citation format and output structure. This agent's prompt will state the citation format and the layout of the final report.

*Visual material needs the `Read` tool.* Competitive analysis involves comparing screenshots, market reports carry charts, and technical docs include diagrams. With `Read` enabled, Claude can analyze images, PDFs and other visual content. The agent is therefore configured with `allowed_tools=["WebSearch", "Read"]`, pairing the built-in web search tool with file reading.

*Removing tools.* The `allowed_tools` list decides what runs without approval, and a tool left off it remains available. When the team decides that the agent should not have a particular tool, that tool goes into `disallowed_tools`, which takes it out of Claude's context entirely.